`client.beta.agents.create` builds a Claude Managed Agents agent in Python from a `name`, a `model`, a `system` prompt that gives it a role, and `tools`. That single list accepts the built-in `agent_toolset_20260401` entry and `"type": "custom"` entries side by side. Agents are persistent, so create one once and reuse its ID.

```python
agent = client.beta.agents.create(
    name="Code Reviewer",
    model="claude-opus-5-6",
    system="You are a senior code reviewer.",
    tools=[
        {
            "type": "agent_toolset_20260401",
            "default_config": {"permission_policy": {"type": "auto"}},
            "configs": [
                {"name": "web_fetch", "enabled": False},
                {"name": "web_search", "enabled": False},
            ],
        },
        {
            "type": "custom",
            "name": "run_tests",
            "description": "Run the test suite",
            "input_schema": {
                "type": "object",
                "properties": {
                    "test_path": {"type": "string", "description": "Path to test file"}
                },
                "required": ["test_path"],
            },
            "permission_policy": {"type": "auto"},
        },
    ],
)
```